Reasoning reaches the client ahead of the answer whenever Claude thinks in a streamed Messages API response. Consider `claude-opus-5-6` asked to plan a no-downtime move of a 2 TB orders table, with adaptive thinking and a summarized display. The stream opens one content block for the reasoning, closes it, and only then opens another for the plan itself. Both blocks get a separate `content_block_start` and `content_block_stop` pair. The first is the `thinking` block at index 0, and the second is the `text` block at index 1.